Multiple organizations contribute to the Model Context Protocol (MCP), and the project does not want any one of them to capture its contributor base. It also wants a contributor's recognition to extend past their employer and wants varied viewpoints involved when advancement is decided. Its mechanism for all three goals is drawing sponsors from different organizations, the two-organization sponsorship rule in SEP-2148 (MCP Contributor Ladder, created on 2026-01-15).